Sofia turned on her cloud provider's metadata restriction for the pods that run her team's Claude Code sessions. A metadata address still responded when she tested it, and she couldn't tell whether the restriction had worked.

Her self-hosted runners use the self-hosted Agent Proxy (public beta), which requires blocking the sessions' account or pod from the cloud metadata server. The egress check script for these runners tests example metadata addresses. Under a cloud control, however, an address can still answer, so a response doesn't settle the question.

The test that matters is whether credentials are handed out. Sofia requests credentials in the way her cloud's documentation describes, then confirms that neither credentials nor a token come back. For runners on VMs, she also checks that the VM's user data doesn't contain a secret.